**Q: We use two Google Cloud projects with Claude Haiku 5.5. Does a conversation's thinking work across both?**

That depends on the offering. On Claude Models on Google Cloud (Google managed), your account is the Google Cloud project. On the Anthropic managed version it's your organization, as on the Claude API, Claude Platform on AWS, and Microsoft Foundry. On Amazon Bedrock it's your AWS account. Under preserved thinking, thinking blocks (reasoning from earlier turns) from Claude Haiku 5.5, Sonnet 5.5, Sonnet 5.6, Opus 5.6, Fable 5.2, and Mythos 5.2 work only in the account that produced them or a linked one. In any other account, the API drops them unbilled, and the drop doesn't fail the request.